Working from a terminal, Grace wants to clear a nonsense test entry that she left in the memory history of her bookkeeping agent. She has an Anthropic API key and two IDs, and she is wondering what JSON payload to write.

None is needed. On the Claude API, the beta Redact a Memory Version endpoint takes a POST without a body, and both IDs travel in the URL:

```bash
curl https://api.anthropic.com/v1/memory_stores/$MEMORY_STORE_ID/memory_versions/$MEMORY_VERSION_ID/redact \
    -X POST \
    -H 'Content-Length: 0' \
    -H 'anthropic-version: 2026-10-21' \
    -H 'anthropic-beta: agent-memory-2026-07-22' \
    -H "Authorization: Bearer $ANTHROPIC_API_KEY"
```

Grace sets `MEMORY_STORE_ID` to the store's `memstore_...` ID and `MEMORY_VERSION_ID` to the `memver_...` ID of the version, which is the single history entry she wants redacted. The key goes in the `Authorization` header as a bearer token, and the reply is a `BetaManagedAgentsMemoryVersion` object.